# Design note: an append-only history for an agent on Claude Fable 5.2

**Constraint.** This agent builds its own Messages API requests for Claude Fable 5.2. The API runs a prefix check, testing whether anything ahead of a thinking block (the `system` prompt, `tools` or an earlier message) differs from when the model produced the block. A failed check returns a 400 error, so the history has to stay append-only.

**Shortening long conversations.** The agent doesn't delete old messages itself. It uses compaction on demand, a beta feature enabled by the `compact-2026-09-04` header, with which our code picks the moment when older turns are replaced by a summary.

**Changing the available tools.** The `tools` field stays fixed. Mid-conversation tool changes, also in beta, let the agent add or remove tools through a message with `role: "system"`. The header is `inline-tools-2026-09-15` on the Claude API, Claude Platform on AWS, Claude Models on Google Cloud (Anthropic managed) and Microsoft Foundry. A second header, `mid-conversation-tool-changes-2026-07-01`, handles changes that name a tool by reference, on the platforms that support it.

**Changing the advisor.** The beta advisor tool names its advisor model in the `model` field of its tool definition. Altering that value edits `tools`, so a new advisor is applied to new conversations only. Otherwise a request that carries earlier thinking blocks would fail the prefix check.

**Stopgap.** Should such an edit reach a running conversation, a request can avoid the 400 error by dropping the affected thinking blocks. It sends the `thinking-binding-controls-2026-08-01` beta header and this field:

```json
{
  "thinking": {
    "type": "adaptive",
    "block_binding": {"prefix_mismatch_behavior": "drop_block"}
  }
}
```

Dropping blocks can raise output tokens, so the agent uses this setting only while the edit is being fixed.